**Does token counting skip the thinking-block signature check?**

*I assumed `/v1/messages/count_tokens` just adds up tokens and ignores whether old thinking blocks are still valid.*

It checks them. On Claude API models with preserved thinking, such as Claude Fable 5.1, each thinking block's `signature` records the system prompt, tools and earlier messages that produced it. The count endpoint runs the same conversation check on replayed blocks as `/v1/messages` does.

The outcome depends on `thinking.block_binding.prefix_mismatch_behavior`. In `error` mode, a mismatched block gets the same 400, along with the `anthropic-thinking-prefix-mismatch` diagnosis header when that is present. That header is unpublished and may be absent. In `drop_block` mode, the endpoint returns 200 and leaves the dropped block out of the token count.